`roles/claude.admin` matters for reporting on Claude Models on Google Cloud (Anthropic managed). No other predefined role grants the permissions for the usage and cost analytics endpoints (beta) or for the legacy usage report, `GET /v1/organizations/usage_report/messages`. Calls to these endpoints use Google Cloud credentials and go to the platform's organization-level base URL. Admin API keys do not work on this platform.